# Worked Example: One Employee's Connector Access Under Claude's Enterprise-Managed Authorization

This hypothetical case follows a designer at a company that uses Okta as its identity provider (IdP) and has turned on enterprise-managed authorization, the Claude feature Anthropic announced on June 18, 2026. The company has enabled the Figma connector, a Model Context Protocol (MCP) connector that gives Claude context from Figma.

**Before the designer arrives.** An admin authorizes the Figma connector once and scopes it to the design group in the IdP. The admin also makes two optional choices: requiring that the connector only ever connects through the IdP, and shortening the access token lifetime.

**First day.** The designer already belongs to the design group and inherits access from that membership. Figma is available the first time the designer opens Claude, with no individual authorization to perform. Anthropic's term for this is zero-touch connector setup.

**Daily work.** The designer moves among Claude chat, Claude Code, and Cowork, and connector access stays consistent across all three. Suppose the designer also has a personal Figma account. The IdP-only requirement prevents that account from being linked to the work tool by accident, which keeps work use and personal use apart.

**Departure.** The company deprovisions the designer. With the shorter token lifetime, connector access expires fast and does not linger on an old token. Anthropic says shorter lifetimes do not impact productivity, because checking access with the IdP is frictionless.